An HVAC contractor has just sent three purchase orders for filters and asks what comes next. Earlier in the session she had turned down a look at her cash outlook.

The restock skill in Anthropic's Small Business plugin names these follow-ups after a run:

- "pay the bills" (`/pay-the-bills`), the natural next step when the bills land, which runs the match, the cash check and the payment gate
- "cash forecast" (`cash-flow-snapshot`), to see what the committed orders do to the next 60 days
- "close the month" (`/close-month`), when the period ends

Claude is told to offer at most three next steps and to skip any offer the owner already declined that session. Because the contractor said no to the cash forecast, Claude should leave it out this time.